**Streaming performance work in the Java SDK, September 2026**

Rebuilding blocks for every text delta of a streamed response was replaced by buffering the deltas, and tool input JSON began to be appended in place. Both streaming improvements shipped on 2026-09-10 in Anthropic Java SDK 2.62.0. Java code that handles `web_fetch` tool errors gained one more error code in that version as well, named `content_too_large`.